**What exactly does `defer_loading: true` do to a tool in the Claude API? I'm new to preserved thinking.**

It holds the tool back. Until a message or a tool search result refers to the tool, it stays out of Claude's context and out of the prefix check, the check a request fails when its system prompt, tools, or earlier messages have changed under existing thinking.

During that time you can add, update, or remove the tool, and none of it counts as a change. After the first reference, each of those does count, and it can make thinking invalid.

Two limits apply. Turning `defer_loading` on or off is itself a change to `tools`. You also need at least one tool that isn't deferred, or the request can get a 400 error that names `defer_loading`.